# Decision Guide: Should You Enable Hookify's `require-tests-run` Rule?

The hookify plugin, found in Anthropic's claude-plugins-official repository on GitHub, turns markdown files into hook rules that watch for patterns and show messages. Among its examples is `require-tests-run`, in the file `plugins/hookify/examples/require-tests-stop.local.md`. Three questions help decide whether to use it.

**What does the rule do?** It keeps Claude from stopping when the transcript shows no test commands. This is a block on stopping, and the rule's own note says so directly: "This rule blocks stopping if no test commands appear in the transcript."

**What is shown when it triggers?** The message opens with the bold line "Tests not detected in transcript!" It then says, "Before stopping, please run tests to verify your changes work correctly." After that it lists the test commands to look for, which are `npm test`, `pytest` and `cargo test`.

**Is it active by default?** No. The example ships with `enabled: false` in its YAML frontmatter, the settings block at the top of the file.

The choice comes down to one criterion, which the note states as follows: "Enable this rule only when you want strict test enforcement."

- If you want strict test enforcement, meaning that stopping is blocked until test commands appear in the transcript, enabling the rule fits its stated purpose.
- If you do not want strict test enforcement, leave the rule disabled, as it ships.

The hookify README lists easy enabling and disabling without restarting among the plugin's features.